A hotel concierge chatbot shows guests a confirmation card before each action, such as booking a table or ordering a taxi. The interface fits only one card per turn. Guests also ask simple questions that need only a written reply.

The Claude API covers both needs with one `tool_choice` setting. By default Claude may request several tools in a response. Keeping the type at `auto`, which is the default, and setting `disable_parallel_tool_use` to `true` caps each response at one tool call:

```json
{"type": "auto", "disable_parallel_tool_use": true}
```

The limit is a ceiling, so zero calls is still possible. Claude remains free to answer in plain text without using any tool. The chatbot therefore handles two cases: one call to confirm, or a text reply to display.